**Mismatches that only the plant can settle**

When two rows share the same key, only the user can say which one is real, so both are shown and neither choosing nor adding them together is allowed. Orphans (a routing with no matching part is one example) and genuinely one-sided records are likewise questions that reformatting cannot answer, and they go into the report alongside the evidence for the possible explanations. "Duplicate keys have no automatic fix, ever" is how the `data-consolidate` skill in Claude for Manufacturing words the first of these instructions to Claude.